An engineer connecting a Microsoft Entra ID workload to the Claude API selects that provider's tile and finds the issuer URL pattern and the supported JWT match fields already filled in. Kubernetes, Google Cloud, AWS and GitHub Actions tiles behave the same way. A colleague whose tokens are signed by Okta, SPIFFE or another standards-compliant provider has no matching tile. In the Claude Console's Connect workload wizard for Workload Identity Federation, that colleague selects **Custom OIDC**.